One company-wide application is what a vendor's link to Anthropic's Verification Portal calls for. The company applies once for Enterprise Frontier Safeguards (EFS, in beta), however many Claude organizations it has. At the other extreme, a company may have no Claude organization at all. In that case it opens the link, creates an organization and selects **Company or organization**. An individual account can't apply.